claude.ai projects and project tags are the basis for chargeback in the Usage and Cost Analytics API (beta). This use belongs to Claude Enterprise organizations, which can break down both cost and token usage by project and project tag. The API itself is shared between organization types: Claude Console and Claude Enterprise organizations call identical endpoints with the same parameters and read the same response fields, so one integration serves the two.